**`X-MCP-Subscription-Id` and `/.well-known/mcp-webhook-receiver.json`**

`X-MCP-Subscription-Id` is an HTTP header name, and `/.well-known/mcp-webhook-receiver.json` is a well-known URL path. SEP-3415 reserves both for the Events extension of the Model Context Protocol (MCP). That extension lets a client subscribe to upstream events and receive them by poll, push or webhook. The proposal was created on 2026-10-05 and reached Final status, and the current MCP specification is authoritative for anything changed afterward.